Whichever state's deadline ranges a clinic is using, federal ranges come with them, because the federal table is "always loaded alongside any state." For Illinois, this means filled-in typical ranges for federal deadlines sit beside state rows that are still placeholders waiting for the supervisor. That arrangement appears in `IL.md`, the Illinois plausibility-bands file of the Claude for Law School Clinics plugin in Anthropic's claude-for-legal repository.